**What's Code Mode? Is it just another name for the Code tab in Claude Desktop on 3P?**

They're separate things. Code in Claude Desktop on third-party (3P) is the embedded Claude Code interface, and it's on by default. Code Mode is an experimental Claude Code feature in which Claude writes scripts that call its tools. It starts off and remains off until a user turns it on in their own Claude Code `settings.json` file. In Claude Desktop on 3P, users can only do so with certain direct provider connections, such as Amazon Bedrock or Microsoft Foundry, when the app isn't managed from the Enterprise Admin Console. Administrators can keep Code Mode off by adding `REPL` to `disabledBuiltinTools`.